**Checking a hook script for common hazards**

A file path containing `..` can signal path traversal, so a script should look for it and block it. Files like `.env`, keys and the contents of `.git/` are sensitive and should be left alone. Shell variables belong in quotes, input data needs validating and sanitizing, and scripts should be referenced by absolute path. Together these make up the security best practices for hooks in Claude Code. This line from a hook script quotes its variable as recommended:

```bash
FILE_PATH=$(echo "$INPUT" | jq -r '.tool_input.file_path // empty')
```